# Worked Example: Applying a Custom Effect to Video and Screen Share in the Zoom Video SDK for Windows

Suppose a Windows application needs to apply a custom effect to a participant's video and also wants the raw data of a screen share. The calls below come from the singleton hierarchy guide in the partner-built Zoom plugin (anthropics/knowledge-work-plugins).

**Picking the path.** From an `IZoomVideoSDKUser`, the SDK offers two rendering paths: the SDK-rendered Canvas API via `GetVideoCanvas()`, and the self-rendered Raw Data Pipe via `GetVideoPipe()`. A custom effect needs access to the frames, so the Pipe fits. The guide recommends it for custom effects, AI processing and recording, since it allows frames to be processed, filtered or recorded.

**Listening for events.** The application derives a class from `IZoomVideoSDKDelegate`, overrides callbacks such as `onUserVideoStatusChanged` (the interface has 80+), and registers it. From then on, events are delivered automatically.

```cpp
sdk->addListener(new MyDelegate());
```

**Subscribing to video frames.** `GetVideoPipe()` returns an `IZoomVideoSDKRawDataPipe`, and its `subscribe(resolution, delegate)` method takes a second kind of delegate, an `IZoomVideoSDKRawDataPipeDelegate` written by the application.

```cpp
user->GetVideoPipe()->subscribe(res, delegate);
```

Frames reach that delegate through `onRawDataFrameReceived(YUVRawDataI420*)`. The SDK does not draw them, so the application converts YUV to RGB and renders the image itself.

**Subscribing to the share.** A share is not reached from the user object in the same way. The application uses the `IZoomVideoSDKShareAction` passed to the `onUserShareStatusChanged` callback:

```cpp
shareAction->getSharePipe()->subscribe(res, delegate);
```

If the share only had to be shown in a window, the call would be `shareAction->getShareCanvas()->subscribeWithView(hwnd, aspect)`, again with `shareAction` taken from the callback.